**Which subscription tools does the Subbly plugin for Claude have?**

The Subbly plugin in the Claude marketplace lists several tools whose names concern subscriptions. Two deal with discounts: `apply_subscription_discount` and `apply_subscription_item_discount`, the second naming a subscription item where the first names the subscription itself. Three begin with `change_subscription`: `change_subscription_item_plan`, `change_subscription_item_variant` and `change_subscription_plans`. For ending a subscription, the plugin lists `cancel_subscription`. These fit Subbly's description of itself as an all-in-one platform for ecommerce and subscription ecommerce business models. The same tool list also includes `archive_subscription_product`, one of the plugin's archive tools.